Knowing that a capital call was announced is different from knowing that it cleared. To answer the second question, recent calls, contributions and distributions have to be matched against what actually moved in the cash account. Addepar supplies those matches as private-fund cash movements, and when it is connected, Anthropic's alts-brief skill (in the Claude for Financial Advisors plugin) takes the platform's matches as given and shows any unmatched item as unmatched instead of pairing it on its own.